One question settles how agents on a self-hosted Claude Managed Agents server should reach the web: do search queries and URLs need to stay under the operator's control? If they do, the operator's own MCP server should supply the web access. Otherwise, for researching topics, reading current documentation, or preserving web access for agents moved off the hosted service, the web tools `web_search` and `web_fetch` are the features to use.